**Years of load testing taught me that the first call is warm-up and gets discarded. Same for a Claude API cache probe?**

Keep it. A cache probe sends one request twice, byte-identical, to test prompt caching, and it prints usage for both requests. Four meters appear each time: the two cache meters, `cache_creation_input_tokens` and `cache_read_input_tokens`, and the two regular ones, `input_tokens` and `output_tokens`. In Python, where `first` and `second` are dicts of each response's usage numbers:

```python
METERS = ("input_tokens", "cache_creation_input_tokens",
          "cache_read_input_tokens", "output_tokens")

for label, usage in (("first", first), ("second", second)):
    for meter in METERS:
        print(label, meter, usage[meter])
```

That gives eight numbers, so cache writes, cache reads and regular tokens can be compared across the pair. Both calls spend real tokens and may execute your tools.